**What a pin holds back in the Plugins API**

A pin in the Claude Enterprise Plugins API keeps members on one version of a plugin. You set it by sending `served_version_id` to `POST /v1/organizations/plugins/{plugin_id}`. The pin always holds back your own uploads, so each one is stored without being served. Its coverage has a limit: it does not always hold back a version that an administrator saves in claude.ai, and such a version can become the served version.